Up to 80 percent less latency and up to 90 percent less cost: these were the maximum benefits Anthropic stated on August 14, 2024 for a new beta feature in the Claude API. The savings came from caching prompts and reusing them, and what a cache read costs depends on the model in use. The beta feature announced with those two figures was prompt caching.